Imagine asking Claude the same question about a financial report several times and getting one revenue figure in some replies and a different figure in others. That disagreement could mean a hallucination, that is, text that is false or inconsistent with the supplied context. Deliberately repeating an unchanged prompt and comparing the outputs for such inconsistencies is the advanced technique named best-of-N verification. Critical facts still require validation, since the method can't remove every hallucination.